**Q: What goes into `field_values.json` when Claude fills a form with the pdf skill from anthropics/skills? Can I name the fields however I like?**

The file is a list of the values to enter in a fillable PDF, and each entry has four properties: `field_id`, `description`, `page` and `value`. The IDs aren't free choices. A `field_id` must match the one reported by `extract_form_field_info.py`, the script that lists the PDF's fields, and `page` must match the page value in its output file, field_info.json. The skill's FORMS.md gives this sample entry:

```
{
  "field_id": "last_name",
  "description": "The user's last name",
  "page": 1,
  "value": "Simpson"
}
```